# Scoping answers for a Managed Agents pilot

A project lead estimating a pilot of Claude Managed Agents needs four answers.

**Where can it run, and how mature is it?** The feature is beta everywhere it is offered: the Claude API, Amazon Bedrock, Claude Platform on AWS, and Claude Models on Google Cloud (Anthropic managed). Its beta header value is `managed-agents-2026-04-01`.

**Which 5-series models are candidates?** There are thirteen. Opus offers `claude-opus-5`, `claude-opus-5-5` and `claude-opus-5-6`. Sonnet offers `claude-sonnet-5`, `claude-sonnet-5-5` and `claude-sonnet-5-6`. Haiku offers `claude-haiku-5-5`. Fable offers `claude-fable-5`, `claude-fable-5-1` and `claude-fable-5-2`, and Mythos offers `claude-mythos-5`, `claude-mythos-5-1` and `claude-mythos-5-2`. `claude-mythos-preview` is supported as well.

**How much tool plumbing falls on the team?** That depends on three choices, each tied to one user event:

- A permission policy that requires confirmation means sending `user.tool_confirmation` to approve or deny agent, MCP, or custom tool calls.
- Custom tools mean replying to each allowed `agent.custom_tool_use` with `user.custom_tool_result`.
- A `self_hosted` environment, and only that, means supplying `agent_toolset` results through `user.tool_result`. Teams using the SDK helpers or the CLI get this step automatically.

**Can one event parser serve everything?** Not without checks. Persisted event types have the form `{domain}.{action}`, as in `agent.tool_use`, but event deltas, which exist only on the stream, break that convention. Webhooks need their own name table, since some names diverge: a stream consumer sees `session.status_idle` where a webhook receiver sees `session.status_idled`.